Fixing the cause of spawn problems does not by itself unblock sessions in Claude Code self-hosted environments (public beta, Team and Enterprise plans). Only two things release a blocked session: a new message from a user, or a retry by an Owner on the environment's **Activity** tab. The autoscaling orchestrator reports how many sessions are in this state through `claude_code_self_hosted_orchestrator_queue_circuit_broken_sessions`, so a nonzero reading can outlast the repair. Alert as soon as it exceeds zero:

```
claude_code_self_hosted_orchestrator_queue_circuit_broken_sessions > 0
```